# Design note: what v1 of the Anthropic Python SDK removes, and where each piece goes

The step from `0.x` to v1 drops legacy and deprecated surface. The removals differ in how much rewriting they demand, which helps in planning the work.

## Renames

These names need only a substitution:

| Removed | Use instead |
| --- | --- |
| `BetaBase64PDFBlockParam` | `BetaRequestDocumentBlockParam` |
| `anthropic.Transport` | `httpx2.BaseTransport` |
| `anthropic.ProxiesTypes` | `httpx2.Proxy` |
| `anthropic._types.AsyncTransport` | `httpx2.AsyncBaseTransport` |
| `agent_toolset.READ_MAX_BYTES` | `agent_toolset.DEFAULT_MAX_FILE_BYTES` |

The transport and proxy types come from `httpx2`, the fork of `httpx` on which v1 is built.

## Arguments to delete

Message methods no longer take `temperature=`, `top_p=` or `top_k=`. The normal fix is to remove them. One exception exists: when an older model still needs such a setting, send it as `extra_body={"temperature": ...}`.

## Work that moves to the server

The beta tool runner, `client.beta.messages.tool_runner`, has lost `compaction_control=` and the `CompactionControl` dict. Compaction means summarising the conversation, and it now happens inside the API instead of through an extra client round-trip. Enable it with `betas=["compact-2026-01-12"]` and a `compact_20260112` edit in `context_management`. Its trigger threshold cannot be lower than 50,000 tokens.

## A whole API

The largest rewrite concerns the legacy Text Completions API. `client.completions.create()` is removed, and so are the `anthropic.HUMAN_PROMPT` and `anthropic.AI_PROMPT` exports. No new constants stand in for them, and the code moves to `client.messages.create()`.